**Checking privacy settings from Claude Code**

*Question:* Can I get at my privacy settings from inside a Claude Code session? Does every account have that option?

*Answer:* The command is `/privacy-settings`. It lets you view and update your privacy settings, or it gives you a link to them on claude.ai.

```
/privacy-settings
```

Not every account has it. Claude Code makes `/privacy-settings` available only to subscribers on the Pro, Max, and Ultra plans, so you need one of those three to use it. To see which commands are available to you in the current session, type `/`, and add a few letters such as `priv` to filter the list.